**The setting changed, but the package manager didn't notice**

Mateus, an iOS developer, installed Claude Code with Homebrew. He edited his settings to ask for the newest releases, yet his upgrades still lag behind a teammate's.

Homebrew installations of Claude Code don't take their release channel from `autoUpdatesChannel`. The cask name decides it: `claude-code` follows the stable channel, typically about a week old, and `claude-code@latest` follows the latest channel. Mateus has the first cask, so for the newest releases he needs `claude-code@latest`. Homebrew installations don't auto-update by default, and the manual upgrade command matches the installed cask:

```bash
brew upgrade claude-code@latest
```

His colleague on a Linux workstation meets a similar rule. When Claude Code comes from the apt, dnf or apk repositories, the chosen repository determines the channel instead of the setting.